A developer at a furniture retailer runs a support assistant that hands Claude the top ten passages from a help center. She notices that the right passage often sits around position forty, so it never reaches Claude. Reranking, described in the Claude Cookbook guide "Enhancing RAG with contextual retrieval" (September 13, 2024), targets this gap in retrieval augmented generation (RAG), where retrieved documents inform Claude's response.

Reranking splits retrieval into two stages. Stage 1, broad retrieval, casts a wide net and fetches more candidates than are needed, such as 100 chunks. Stage 2, precise selection, runs a specialized reranking model that scores those candidates and keeps only the top-k, meaning the k most relevant ones.

In her case, the first stage would pull in the passage at position forty, and the second stage would get a chance to promote it into the final ten.